An `error` result is what Claude Managed Agents (beta) reports when a workflow run fails. A workflow run is one execution of a program that an agent wrote to run many agents. The result appears in the `result` field of the run's `workflow_run.status_ended` event and nests an `error` object with its own `type` and `message`:

```json
{"type": "error", "error": {"type": "timeout_error", "message": "..."}}
```

The outer `type` marks the run as failed, and the inner `type` names the kind of failure. In this example it is `timeout_error`, which means the run reached its lifetime limit. The `message` text is safe to log.